**Design note: ranking cost levers for a Claude workload on a cloud platform**

**Context.** A team runs Claude through Bedrock and wants to lower spend. It has no usage or cost reports, no application usage logs and no bill total to hand. It has the request-building code and a rough daily request volume.

**Step one: filter by platform.** Features on Anthropic's first-party Claude API cannot be assumed to exist on Bedrock, Vertex, Foundry, Claude Platform on AWS, or Claude Models on Google Cloud (Anthropic managed). We check each candidate lever against the target platform before sizing it. One that the platform lacks can't ship, so it is not ranked. It goes under "skipped" with the availability reason.

**Step two: size what remains, before editing code.** Each surviving lever gets a savings ceiling, its maximum possible saving, and the ceilings order the shortlist. Estimates and measurements must look different in the report, so the available data fixes the unit.

**Step three: choose the unit.** A pure code read supports only relative buckets, "largest / medium / small", or an order-of-magnitude band. We will publish no specific figures.

**Informing the caching bucket.** If prompt caching passes the platform filter, the daily volume gives a rough hit rate. Converting volume to requests per second (lambda) and assuming Poisson arrivals, the hit rate is approximately `1 - e^(-lambda·TTL)`, where TTL is the cache entry's lifetime in seconds. This helps place caching in a bucket.

**What would change the report.** App-side `usage` logs or a bill total would let us quote percentages of the bill. Usage and cost reports would let us quote dollar ranges labeled `measured`.